**`years_labels` in the revenue-by-geography chart**

`years_labels` is the list of x-axis labels in the revenue-by-geography stacked bar chart (chart 04) of the initiating-coverage skill, part of the equity-research plugin in Anthropic's `anthropics/financial-services` repository. Projected years in it carry an "E" suffix. In the example, 2020 through 2024 appear plain and are followed by 2025E through 2029E. The labels are rotated 45 degrees and right-aligned.

```python
years_labels = ['2020', '2021', '2022', '2023', '2024',
                '2025E', '2026E', '2027E', '2028E', '2029E']

ax.set_xticks(x)
ax.set_xticklabels(years_labels, rotation=45, ha='right')
```